**Using ambient AWS credentials for Bedrock inference (Claude apps gateway)**

When AWS credentials are already available to the Claude apps gateway through env vars, `~/.aws/credentials`, an ECS task role, EC2 instance metadata, or IRSA on EKS, none need to be written in `gateway.yaml`. Those sources make up the AWS SDK's default credential chain. The preferred way to route inference through Amazon Bedrock is to rely on that chain, which an upstream does by declaring `provider: bedrock`, a `region`, and `auth: {}`.

```yaml
upstreams:
  - provider: bedrock
    region: us-east-1
    auth: {}                           # preferred: AWS default credential chain
```